**Protecting partial work across a paused Skill operation**

Intermediate files that an Agent Skill has written are at risk when a long operation on the Claude Messages API ends with the `pause_turn` stop reason and gets resumed. A continuation request that lists only the Skills runs in a new container, losing the files from earlier in that turn. The safeguard is to return the paused response's container ID inside the same `container` object that names the Skills. In the Anthropic Python SDK that entry is `"id": response.container.id`.